# Design note: a release step that uploads Plugins

**Scope.** The step creates new organization-owned Plugins through Create Plugin (`POST /v1/organizations/plugins`) in the Claude Plugins API, which only Claude Enterprise organizations without HIPAA readiness enabled can use.

**Packaging.** The endpoint takes a version's files in two forms. In the first, each file is its own part, and the part's filename is the file's path within the Plugin, for example `skills/review-pr/SKILL.md`. In the second, one `.zip` or `.plugin` archive holds everything. This design uses the archive, because the request then has a single file part however many files the Plugin contains. A check before upload confirms that `.claude-plugin/plugin.json` is present, since the manifest is required in both forms.

**Destination.** `marketplace_id` is a configurable setting. A configured value must carry the `marketplace_` prefix and point to an organization-owned `manual` marketplace, where Plugins are uploaded rather than synchronized from a repository. With no value the field is omitted, and the Plugin lands in the organization's library marketplace, itself a `manual` marketplace that is created on first use.

**Release notes.** The changelog entry is sent as `release_notes` after a length check against the 5,000-character maximum. The text is stored with the version and shown in its version history in claude.ai.

**Verification.** The step compares the returned `components` array with what was packaged, and it skips the comparison when the array is null, which means not enumerated. Matching depends on how `name` is defined for each type:

| `type` | `name` holds |
|---|---|
| `skill`, `command`, `agent` | the component's own name |
| `mcp_server` | its key in the manifest |
| `hook` | the event it runs on |
| `cli` | the executable |

`description` is not compared for MCP servers, hooks, or CLIs, where it is always null.